An accountant's invoice assistant, built in Python by her nephew Emil, crashes whenever the Model Context Protocol (MCP) server turns down a call that Claude made. The whole question is lost and she has to start over.

In the MCP Python SDK (2.4.0 or higher), a rejected call raises `MCPError` from `call_tool`. The Python "Build an MCP client" tutorial catches it and reports the failure to Claude instead of ending the query, so the model can correct its mistake. Skipping the call isn't an option, because every `tool_use` block (Claude's request to run a tool) still needs a matching `tool_result`.

```python
try:
    result = await self.client.call_tool(tool_use.name, tool_use.input)
except MCPError as error:
    tool_results.append(
        {
            "type": "tool_result",
            "tool_use_id": tool_use.id,
            "content": f"Tool call {tool_use.name} failed: {error}",
            "is_error": True,
        }
    )
    continue
```

The `tool_use_id` ties the failure to the request it answers.